Out of every 100 potential support tickets, self-service options should resolve 20 to 30 before they ever enter the routing system, and top performers resolve 40 or more that way. The larger this share, the more effective the triage that happens ahead of routing. Teams that set success criteria for ticket routing with Claude can include it under the name self-service deflection rate, one of the common criteria that might be useful with or without an LLM.